A week of investigation into a slow customs-form assistant ended in a twelve-slide deck listing everything that takes any time at all. The freight broker who commissioned it still didn't know what to fix first.

Finding where time goes in a Claude API workload should end in one statement: the largest term of the latency equation, meaning the part of a task's wait that contributes most, together with the evidence for it. The evidence comes from the application's logs (timestamps and `usage` objects rolled up per task), from the request-building code and agent loop, or from a billed timed baseline run. A useful conclusion might read: "Time between calls is the largest term; the loop waits on slow tariff lookups run one at a time." A figure in seconds may be attached only if it was actually timed.